Before shipping on-demand tool loading, the maintainer of a library-circulation assistant raises a worry in review. The app uses the Claude API's strict mode, which builds and caches a grammar from the tools. Will the grammar be rebuilt whenever another tool appears mid-conversation?

On Claude 5.5 and earlier models, it will not. `defer_loading`, the setting that keeps a tool out of the system-prompt prefix until the model discovers it through tool search, works independently of grammar construction. The strict mode grammar is built from the full list of tools, whichever of them are deferred. Loading a deferred tool such as "renew a loan" therefore preserves grammar caching, and prompt caching is preserved as well because the prefix stays untouched.

The maintainer should note the model condition: this behavior is stated for Claude 5.5 and earlier models.